The Pharmacology part (C3) of the Drug Background in Anthropic's clinical-trial-protocol skill reports pharmacokinetics and pharmacodynamics, each only if known. Pharmacokinetics is broken into absorption (bioavailability, Tmax or time to peak concentration), distribution (Vd or volume of distribution, protein binding), metabolism (CYP enzymes, metabolites) and excretion (t1/2 or half-life, renal or hepatic elimination). Pharmacodynamics covers dose-response, time course and target engagement. The skill belongs to the healthcare plugin in anthropics/healthcare.